Python code that should let Claude look up a named document and read it with citations needs two dictionaries in one list. The first allows up to 3 searches; the second allows up to 5 fetches and sets `"citations": {"enabled": True}`. Passed as `tools` in a Messages API call to `claude-opus-5-6`, they enable the `web_search` and `web_fetch` tools together.

```python
import anthropic

client = anthropic.Anthropic()

tools = [
    {"type": "web_search_20250305", "name": "web_search", "max_uses": 3},
    {"type": "web_fetch_20250910", "name": "web_fetch", "max_uses": 5, "citations": {"enabled": True}},
]

response = client.messages.create(
    model="claude-opus-5-6",
    max_tokens=4096,
    messages=[{"role": "user", "content": "Read the README from the anthropics/anthropic-sdk-python repository"}],
    tools=tools,
)
print(response)
```